Claude for Outlook places Claude in the Outlook inbox as a sidebar. It helps triage mail, and it drafts replies using context from related threads and from the user's calendar. Given a long email chain, Claude for Outlook can turn it into a clear summary or into a set of next steps. It is one of the Claude for Microsoft 365 sidebars, alongside those for Excel, PowerPoint and Word.